Naming, organization, scalability, maintainability and performance are the five headings under which advice on arranging Claude Code plugin components is grouped in Anthropic's official plugin repository. A component here means a part of a plugin such as a command, agent, skill, hook or script. These five groups form the final Best Practices part of `component-patterns.md`, a reference belonging to the plugin-structure skill of the plugin-dev plugin in the GitHub repository anthropics/claude-plugins-official.